A marina's developer has a virtual desktop running with the berth-booking program open. Claude, called through the Claude API with the computer use tool (`computer_toolset_20260801`), returns this block, yet the pointer stays where it was:

```json
{
  "type": "tool_use",
  "id": "toolu_01WkoTUvSHDzTBu2xnGk8Ep8",
  "name": "left_click",
  "toolset_name": "computer",
  "input": { "coordinate": [512, 742] }
}
```

The block is only an abstract request. What's missing is the set of tool implementations: integration code that turns requests such as "move mouse" or "take screenshot" into real operations in the virtual environment. A computer use environment needs this code alongside its virtual display, desktop, applications and agent loop.

She writes handlers that dispatch on the member `name` together with `toolset_name` and perform the action using the block's `input`. Anthropic's reference implementation has working versions at https://github.com/anthropics/claude-quickstarts/tree/main/computer-use-demo/computer_use_demo/tools.